**Four beliefs about grading a Claude app that don't hold up**

An eval for a Claude-powered application combines input examples, a way to run the app on them, and a grader that scores each output. The `/claude-api build-eval` workflow contradicts several common assumptions about the grader.

*"Every case needs a correct answer in `expected`."* Most cases do carry an `expected` field beside the input, but it holds ground truth only some of the time. The grading method is settled first, and the field then takes whatever shape that method needs. Designing the field first and choosing a grader to fit it reverses the order.

*"Accuracy is enough for a yes-or-no task."* When the set mixes positives (cases the app should flag) with negatives (cases it should leave alone), the proposal should use the confusion-matrix metrics. Precision is the share of flagged cases that deserved the flag, recall is the share of positives that were caught, and specificity is the share of negatives correctly left unflagged. Accuracy by itself is not the recommended report for such a set.

*"A percentage is the clearest way to report speed."* A statement like "33% faster than baseline" conceals the scale: the reader cannot tell whether a turn lasts 2 s or 20 s. People feel the absolute value in production, so a figure such as "19.8 s/turn" leads and the relative change follows it.

*"A carefully written rubric can be approved by reading it."* A rubric, the list of criteria a judge model applies, may read well and still reward the wrong thing. No amount of rereading exposes that. The flaw shows only when the grader is run on a handful of cases and its grades are examined beside the outputs that earned them.